Every Friday, Darnell scrolls back through a week of team messages to work out what was decided and what the sales director was worried about. As product manager for a scheduling tool, he would like Claude to see those conversations without his copying them over.

If his team talks in Slack, Anthropic's product-management plugin covers it. Slack is the chat tool among the plugin's included MCP connections, the links that let Claude draw on outside tools. The README gives its purpose as team context and stakeholder threads, which matches what Darnell digs for.

Chat feeds into the plugin's `/stakeholder-update` example, where Claude pulls context from the project management tool, chat, and docs before generating an executive summary. Without Slack connected, Darnell would provide that context manually. For a different chat product, the plugin's CONNECTORS.md file lists alternatives.